**When the connector wizard can't list an MCP server's tools**

A server on a private network, or one that demands authentication, often can't be reached when a Claude for Government administrator adds it as a connector and the wizard attempts to read its tool list. The attempt comes from the administrator's browser and carries no guarantee of success. This does not block setup, since the following step accepts tools entered by name, and policy can be set on those. The best-effort listing attempt is called tool discovery.